Picture a security operations system where alerts are processed stage by stage and every event sets off the following one. The agents in such a system react to events in a pipeline, so what matters is getting each event to an agent capable of handling it. Anthropic's "Multi-agent coordination patterns: Five approaches and when to use them" uses this illustration to argue that, between shared state (a store all agents read and write) and a publish-and-subscribe design, the better choice here is the latter: the message bus, which routes events efficiently.